**Q: We've run TeamCity for years. My impression is that the TeamCity CLI plugin for Claude is read-only, good for looking at builds and logs and nothing else. Is that right?**

No. According to its listing in the Claude plugin marketplace on claude.com, the TeamCity CLI plugin does enable Claude to explore builds and view logs, but it also enables Claude to start jobs and to manage queues and agents. Starting a job is an action, so the plugin goes beyond reading. The listing ends its list of capabilities with "and more," which means these tasks aren't presented as the complete set. The plugin is an agent skill that interacts with TeamCity CI/CD using the `teamcity` CLI (command-line interface).